The new Claude experience combines chat and Claude Cowork. It is rolling out to Pro, Max, and Ultra plans, and on Team and Enterprise plans it is available where the setting **Chat and Cowork unified** is turned on. You can check whether you have it by looking at the message box: if the "Chat" and "Cowork" options no longer appear there, you are in the new experience, and some Cowork steps may look different.